**Which languages have a Deepgram SDK, going by the Claude Cookbooks?**

Four languages or platforms are listed. The Deepgram README in the Claude Cookbooks (`third_party/Deepgram/README.md` in `anthropics/claude-cookbooks`) links to a software development kit (SDK) for each of these:

- Python: `deepgram-python-sdk`
- Node: `deepgram-node-sdk`
- .NET: `deepgram-dotnet-sdk`
- Go: `deepgram-go-sdk`

All four repositories belong to the `deepgram` organization on GitHub, so the Go SDK, for instance, is at https://github.com/deepgram/deepgram-go-sdk and the Python one is at https://github.com/deepgram/deepgram-python-sdk. The README places them among its favorite resources for getting started with Deepgram.